Printing Claude's text live and then keeping the last message of a tool run takes two nested `range` loops and one call after them. Each loop delivers an error next to its value, and both errors are checked. The inner loop prints the text of each event, which is empty unless the event is a text delta.

```go
for events, err := range runner.AllStreaming(ctx) {
    if err != nil {
        log.Fatal(err)
    }
    for event, err := range events {
        if err != nil {
            log.Fatal(err)
        }
        fmt.Print(event.Delta.Text)
    }
}
message := runner.LastMessage()
```

This is how Go code consumes the Claude API Go SDK's beta streaming tool runner through `AllStreaming` and `LastMessage`.